**Q: I keep seeing "Pigment" in the Claude marketplace. What is it, in plain terms?**

Pigment is a connector listed in the Claude marketplace under the tagline "Analyze business data". It links Claude to your Pigment workspace so that you can analyze the data held there without leaving Claude. In practice, the analysis happens inside Claude while the numbers come from Pigment. The listing page has an "Add to Claude" link, which opens in a new tab. The connector works on data from your own Pigment workspace, so it is relevant to people who already keep planning data in Pigment.